A Claude user with questions about economies, markets, sectors, or regions may want answers that draw on an economic research provider's reports, data, and forecasts. One plugin in the Claude marketplace supplies such material from Oxford Economics: the Oxford Economics MCP connector, which opens that company's research, reports, and economic data and forecasts to Claude.